Twelve months is the dividing line in the US: once a public disclosure, sale or offer for sale is older than that, the one-year grace period of 35 U.S.C. § 102(b) is spent. Abroad, the EU, China, Japan and most non-US countries impose an absolute novelty bar, so any public disclosure anywhere before filing can be fatal to a business that wants foreign rights, even while a US filing remains possible. Both cases receive the 🔴 "likely barred" rating from `/ip-legal:invention-intake`, a skill in the ip-legal plugin of Anthropic's claude-for-legal repository.